**The Model Context Protocol in Claude Code**

The Model Context Protocol, or MCP, is an open standard for connecting AI tools to external data sources and services. In Claude Code it is the route by which Claude gains new tools for Slack, Jira, databases, browsers, and hundreds of other integrations.

The program on the other side of the connection is called an MCP server. A server can supply three kinds of things to Claude: tools, prompts, or resources. Claude Code accepts a server from four places:

1. the `claude mcp add` CLI subcommand;
2. an entry in `.mcp.json`;
3. a plugin, which is an installable bundle of skills, hooks, subagents, and MCP servers;
4. a claude.ai connector, which is a server added to your claude.ai account.

One variety, the local stdio server, runs as a process that Claude Code itself starts. The server's configuration has a `command` field and an `args` field, and Claude Code launches the process from those two values. The word "command" misleads newcomers here. These fields have nothing to do with the commands, such as `/clear` or `/model`, that you type at the Claude Code prompt.

Every tool that a server offers has a schema, and schemas take up room in the context window, the working memory of a session. MCP Tool Search is the mechanism that saves this room by deferring the schemas until they are needed. At startup, only tool names and server instructions load. When Claude decides to use a specific tool, it fetches that tool's full schema on demand. A connected Jira server that sits idle for a whole session therefore consumes little context.